**Showing zeros as dashes and years without commas**

A year should read `"2024"` rather than `2,024`, so it is stored as text. A zero should appear as `-`, even in a percentage cell, and a negative in parentheses; the format `$#,##0;($#,##0);-` shows both. Multiples take `0.0x`, and currency takes `$#,##0` with its unit stated in a header like `Revenue ($mm)`. These are the financial-model defaults in Anthropic's xlsx skill, which apply when neither the user nor the existing file calls for something different.